The booking API behind Omar's restaurant-reservation agent sometimes rejects a request. When that happens his function throws, and the raw exception is what surfaces. He would rather give Claude a clear sentence it can act on.

In the Claude Agent SDK, the handler of a custom tool (the async function that runs when Claude calls the tool) can return `isError: true`. This optional field signals a tool failure so Claude can react to it, and it lets Omar compose the error message Claude reads instead of surfacing the raw exception. The message goes in the required `content` array. In his TypeScript handler, after calling `fetch`:

```typescript
if (!response.ok) {
  return {
    content: [{ type: "text", text: "The booking service rejected this time slot. Try another time." }],
    isError: true
  };
}
```

Successful calls return `content` as usual, without the flag.